**Q:** I'm an Owner, and my team's custom role has "All capabilities". Surely we're all covered by role-limited Inference hooks?

**A:** Those settings don't cover you. When Inference hooks are limited by role (`rbac_inclusion_enabled` is on in the `inference_hooks_config_updated` activity of the Claude Compliance API feed), only members whose role grants the Inference hooks inspection permission have their requests sent to the organization's endpoint.

Only a custom role that this permission was added to grants it. Setting a role's "Capability access" to "All capabilities" or "All generally available" does not grant it. Members on a built-in role such as User, Admin or Owner never have the permission, so your own requests as an Owner are not sent. For your team, the permission has to be added to their custom role.